**Recording the license of a dependency**

Helene keeps the spreadsheet of third-party libraries for a studio that makes C# desktop software for architects. A developer has added the library for calling Claude, and an older note in the spreadsheet lists it as MIT. She wants the entry to be accurate.

The Anthropic SDK for C#, the official client for the Claude API, is licensed under the Apache License, Version 2.0. The project changed to that license from the MIT License, and two things keep the earlier terms. Versions released before the change remain under the MIT License, and so do third-party contributions merged before it.

Helene records Apache License 2.0 for a version released after the change and notes the MIT exception for those earlier contributions. If the studio were using a version released before the change, MIT would be the correct entry.